Why did one category, "business process and operations," take a third of all usage? Anthropic offered a likely partial explanation: the classification scheme lacked separate categories for finance, HR, and marketing, and that broad category is the one that best represents those functions. The company raised this as a limit on what its taxonomy could split out in "How people are using Claude Cowork," its study of Claude Cowork sessions sampled May 11–31, 2026.